Beta headers on the Claude API let a request use experimental features and new model capabilities before those become part of the standard API. The dreams research preview in Claude Managed Agents, where Claude reviews past sessions to curate an agent's memory store, is reached this way. Its required beta headers are `managed-agents-2026-04-01` and `dreaming-2026-04-21`, and the first one alone does not grant access to dreams.